A university librarian, Omar, keeps a guide to the research add-ons that staff use with Claude. For each entry he records exactly which named operations the add-on exposes, and he has reached the one that searches academic papers.

That add-on is the Consensus connector, which links Claude to peer-reviewed scientific literature. It provides eight tools, the named operations that it makes available to Claude. Its Claude marketplace listing gives them in this order:

```
search
create_thread
add_to_thread
get_thread
find_threads
get_full_text
get_references
get_citations
```

Omar can group them by name for his guide. One is `search`. Four mention threads: `create_thread`, `add_to_thread`, `get_thread`, and `find_threads`. The remaining three are `get_full_text`, `get_references`, and `get_citations`. He copies the names exactly, in lowercase with underscores.